Revenue, Growth %, Margins and EBITDA are the key metrics needed when a pitch deck slide sums up a company's finances. Such a slide usually calls out headline figures, tabulates actual results for recent years, tabulates estimates for future years, and shows growth rates and margins, while trend charts are optional. The Pitch Agent plugin's pitch-deck skill, in the anthropics/financial-services repository, describes this as the financial summary slide in its reference file `slide-templates.md`.